**`Box` element in a Claude Code mod**

`Box` is the layout element of a Claude Code mod's interface. It arranges the elements in its `children` in a row with `flexDirection: 'row'` or in a column with `flexDirection: 'column'`. Props such as `gap` and `columnGap` add space between them, and a `Box` can contain other `Box` elements. This JavaScript call puts three pieces of text side by side, four columns apart:

```javascript
Box({
  flexDirection: 'row',
  columnGap: 4,
  children: [Text({ children: ['a row'] }), Text({ children: ['of three'] }), Text({ children: ['items'] })],
})
```